When the data for an agent is a real directory of code, a participant in the freeform breakout of Anthropic's Agent SDK workshop (anthropics/agent-sdk-workshop) has no JSON file to prepare for it. The step to take is pointing `DATA_DIR` at that code directory rather than at `02-breakouts/freeform/data`. The tool category that is set up this way is named `code`.